A coding agent on Claude Fable 5.2 notices a bug, mentions it, and moves on without fixing it. Another copies code that already exists. For both, Anthropic's suggested remedy is to say who owns the code. Other symptoms have other remedies. Users who see nothing during a lengthy agentic turn need the agent to keep them informed. A session that launches subagents beyond what the job calls for needs expectations set for subagents. Begin with whichever fix fits the behavior you actually observe.